Nobody at the property-management firm knows how often the new prompt filter misfires. Its developer has been replaying invented samples by hand, and she would rather measure false alarms on what staff really send to Claude, without interrupting anyone.

Shadow mode in Inference hooks fits this trial period. Inference hooks, available to Claude Enterprise organizations, send checked items such as prompts and tool calls to the organization's AI security server for an allow or deny verdict. An Owner or Primary owner turns **Enforce verdicts** on and sets **Mode**, under **Failure handling**, to **Shadow mode**. The server then receives what was chosen for checking and answers as usual, but a deny blocks nothing.

Although it shares a dropdown menu with **Allow the request** and **Block the request**, **Shadow mode** is a rollout tool and not a failure policy. Denials start blocking once **Mode** moves to either of those two options.